# Choosing a pagination style in the Anthropic Java SDK

List methods such as `client.messages().batches().list()`, which lists message batches, return paginated results from the Claude API. The Anthropic Java SDK lets an application read them item by item across all pages or one page at a time.

**Every item, synchronous client: `autoPager()` as an Iterable.** The method fetches further pages automatically as they are needed.

```java
BatchListPage page = client.messages().batches().list();

for (MessageBatch batch : page.autoPager()) {
    IO.println(batch);
}
```

**A capped or chained pipeline: `autoPager()` as a Stream.**

```java
page.autoPager()
    .stream()
    .limit(50)
    .forEach(batch -> IO.println(batch));
```

**Control over each page fetch: manual pagination.** Read the current page with `page.items()`, ask `page.hasNextPage()` whether more exists, stop on `false`, and otherwise assign `page = page.nextPage()`. This suits code that does some work at each page boundary.

**Asynchronous client: subscribe.** The call `client.async().messages().batches().list()` yields a `CompletableFuture<BatchListPageAsync>`. On that page type, `autoPager()` gives an `AsyncStreamResponse`, which delivers items to a callback passed to `subscribe`:

```java
CompletableFuture<BatchListPageAsync> pageFuture = client.async().messages().batches().list();

pageFuture.thenAccept(page -> page.autoPager().subscribe(batch -> {
    IO.println(batch);
}));
```

The page and item classes live in `com.anthropic.models.messages.batches`. `IO.println` is the JDK 25 form of console output. The SDK supports Java 8 and later, and on an earlier JDK `System.out.println` takes its place.